# Worked example: getting Claude for Excel onto a LiteLLM gateway

An analyst is connecting Claude for Excel, one of the Claude for M365 add-ins, to her company's LiteLLM gateway. An LLM gateway routes the add-in's requests to the provider the organization chose, and connecting takes a gateway URL and an API token from IT. This gateway uses `gateway_api_format: anthropic`.

**First attempt: "Connection refused".** That message means the gateway URL is unreachable from her network. She and IT go through four checks: the URL is correct, the service is running, no firewall or VPN restriction blocks the connection, and every domain on the add-in's network allowlist is allowed. A VPN restriction turns out to be the cause, and IT lifts it.

**Second attempt: 404 Not found.** The add-in could not reach the API path it expected. She compares what she typed with what the field wants:

```text
Entered:  https://litellm.example.com:4000/v1/messages
Correct:  https://litellm.example.com:4000
```

The field takes the base URL alone, so she removes `/v1/messages`.

**Third attempt: sign-in stops with an error.** A gateway using `gateway_api_format: anthropic` must also answer this call:

```text
GET /v1/models
```

Sign-in cannot finish when that call fails. IT finds that the gateway isn't serving the route and fixes it, and she signs in.

**Later: a request fails in the chat pane.** The add-in shows its own wording, but IT wants the message that the gateway itself returned. She selects Copy error details next to the error (the copy icon does the same job) and sends the text under `Raw error`, which holds the gateway's or provider's own message. The same step works for 400 and 401 errors.